Seating charts and vendor timelines come out of a wedding planner's Claude agent, and the developer would like the saved copies to be recognizable at a glance. The first draft joins the output folder with whatever name each file reports.

In Claude Managed Agents (beta), that name isn't under your code's control. A session file's `Filename` was chosen by the agent or by whoever uploaded the file, so C# code should build the local path from `file.ID`. Here `file` is an item listed by `client.Beta.Files.List` and `outDir` is the destination directory:

```csharp
using var download = await client.Files.Download(file.ID);
await using var target = File.Create(Path.Combine(outDir.FullName, file.ID));
await (await download.ReadAsStream()).CopyToAsync(target);
Console.WriteLine($"{file.ID} {file.Filename}");
```

The last line keeps things recognizable. Printing the reported name beside the ID shows which saved file is the seating chart, without that name ever becoming part of a path.